**Do I have to keep flipping to a terminal window to use Claude Code? I live in VS Code all day.**

No. Claude Code has a VS Code extension that puts it inside the editor, so you can work without switching to a separate terminal. The extension gives you inline diffs, an integrated terminal, and file context. It works with third-party providers too. Some features stay exclusive to the command-line interface (CLI), namely scripting and the Agent SDK, and the extension trades them for tighter editor integration. If you also use the CLI or Claude Code Desktop on the project, local sessions in all three read the same settings, `CLAUDE.md`, and `.mcp.json` files.